"It passed the check, so why was it refused?" asks the developer of a microscopy notebook. Every stitched slide image goes through a token estimate first, and a returned number is treated as approval. Some slides still fail when the real request goes out.

The Claude API's Token counting endpoint was answering a different question. It estimates an image's token cost from the image's dimensions and doesn't fully process it. A successful count therefore says nothing certain about whether the image is within the Messages API's request limits, and an image can count successfully and then be rejected when sent. Keep the count for estimating cost. Separately, handle rejections on the Messages call itself, where a request beyond those limits fails with a validation error.